Priya builds a nightly reporting service on the TypeScript Agent SDK. Her dashboard marks a multi-step job as "running" as soon as the tool result comes back, yet some jobs sit there forever and produce nothing.

The cause lies in how the `Workflow` tool reports. It returns its `WorkflowOutput` immediately after accepting the invocation, and the final result arrives later as a task completion. A launched status therefore doesn't prove that anything started. When a workflow script fails its syntax check, the output still carries `status: "async_launched"`, but `error` is set and the script never runs.

Her handler needs to look at `error` first:

```typescript
function started(out: WorkflowOutput): boolean {
  if (out.error) {
    console.error(out.error);
    return false;
  }
  return true;
}
```

With that check, broken scripts show as failures, and healthy runs wait for their task completion.